`/phone/users/{userId}/calling_plans` is the Zoom Phone API path for a user's calling plan. In the Phone reference of the partner-built Zoom plugin, `POST` on this path assigns a calling plan to the user and `PUT` on the same path updates it. Unassigning a plan uses `DELETE` on a longer path that adds `{planType}`.

```
POST   /phone/users/{userId}/calling_plans              assignCallingPlan
PUT    /phone/users/{userId}/calling_plans              updateCallingPlan
DELETE /phone/users/{userId}/calling_plans/{planType}   unassignCallingPlan
```